"The field I need sits one level down, inside another object," writes a developer of a ski resort concierge bot in the team chat. Her Go structs for the Claude API don't include that inner field, so she plans to marshal the body, edit the map and send the bytes herself.

The Anthropic Go SDK can reach nested positions directly. Its request option `option.WithJSONSet()` takes an sjson path, the syntax of the tidwall/sjson library, followed by the value to set. This example uses made-up `Foo` types:

```go
params := FooNewParams{
	ID: "id_xxxx",
	Data: FooNewParamsData{
		FirstName: anthropic.String("John"),
	},
}
client.Foo.New(context.Background(), params, option.WithJSONSet("data.last_name", "Doe"))
```

The path `data.last_name` places `last_name`, with the value `Doe`, inside the body's `data` object. For her bot, she writes the path to her own nested field and passes the option alongside her typed params.